The hosted container has no command sandbox, and Claude Code 2.1.325 adjusted startup to account for that. Cowork cloud sessions, cloud scheduled tasks and Claude Code on the web were all changed in that release so that they start anyway. The setting they start in spite of is `sandbox.failIfUnavailable`.